**I was reading through the design plugin in Anthropic's knowledge-work-plugins repo on GitHub and kept seeing things like `~~design tool`. What do the two tildes mean?**

They mark a placeholder. Files in the design plugin use the pattern `~~category` to stand for whatever tool the user has connected in that category. When a file says `~~design tool`, it might mean Figma, Sketch, or any other design tool that has an MCP server, which is the connector through which the plugin reaches a tool. The text after the tildes names a kind of tool, and the product it refers to depends on what you have connected.